**Q: My Managed Agents log shows an outcome evaluation starting with `iteration: 1`. That's the first grading pass, isn't it?**

It is the second. In the Claude API's Managed Agents beta, `iteration` on the `span.outcome_evaluation_start` event is 0-indexed: 0 is the first evaluation, 1 is the re-evaluation after the first revision, and the count continues from there.

The event is emitted when an outcome evaluation cycle begins. An outcome describes what the agent should produce and is defined with a `user.define_outcome` event. The start event's `outcome_id` is the `outc_` ID of the outcome being evaluated, so you can tell which outcome a cycle belongs to. It also has an `id` and a `processed_at` timestamp for when the evaluation started.